`claude_code.py` in the archived riv2025-long-horizon-coding-agent-demo repository depends on five modules under `src/`. From `src/security.py` it uses `bash_security_hook`, `universal_path_security_hook` and `track_read_hook`. It uses all the constants in `src/config.py`, `TokenTracker` from `src/token_tracker.py`, `LoggingManager` from `src/logging_utils.py`, and `get_project_prompts_dir` from `src/session_manager.py`. The security module has a dependency of its own on `src/config.py`, where it reads `ALLOWED_BASH_COMMANDS` and the `BLOCKED_*_PATTERNS` constants.